A podcast production tool asks a Claude agent to write show notes and chapter lists for each episode. Afterward the developer needs to see every file belonging to that one episode's run in Claude Managed Agents.

The beta file listing in the Anthropic Java SDK can be scoped to a single session. `FileListParams`, from `com.anthropic.models.beta.files`, takes the session ID through `scopeId` and the beta value `managed-agents-2026-04-01` through `addBeta`:

```java
import com.anthropic.models.beta.files.FileListParams;

var page = client.beta().files().list(FileListParams.builder()
    .scopeId(session.id())
    .addBeta("managed-agents-2026-04-01")
    .build());
for (var entry : page.autoPager()) {
    System.out.println(entry.id() + " " + entry.filename());
}
```

The call returns a page of results, and `page.autoPager()` iterates over all entries. Each one exposes `id()` and `filename()`, which the tool can show in its episode view.